**Q: Is it true that Cursor's remote agents can show you a video of what they did?**

Yes, according to co-founder Michael Truell. He told Anthropic that Cursor, the AI coding platform, had been doing a bunch of recent product work on remote coding agents that can run for long periods of time. Describing how they report back, he said, "The agents can come back to you and show their work with a video of what they've run and tested." Truell credited the computer use capabilities coming out of new Claude model releases with enabling that work, without naming a specific model version. He also described giving coding agents their own computer as an important blocker to tackle.